`first_id` and `last_id`, two fields in responses from the Compliance API's Activity Feed (`GET https://api.anthropic.com/v1/compliance/activities`), are the values a client saves for cursor-driven incremental reads. Request pages until `has_more` comes back `false`, take `first_id` from that final response, and store it. On the next run, send the stored string unchanged as `before_id`, and the feed returns activities newer than that point. `last_id` serves the reverse direction: persist it and pass it as `after_id` when running a backfill. Cursor values are opaque strings that a client must not parse.